"Who made this account?" a developer at an event-venue booking company asks in team chat, pasting an identifier from the Claude token report. Nobody did, and it is missing from the list of service accounts the company created. The team recently began running vendor-comparison tasks with Claude Managed Agents.

The two facts are connected. Usage from some Claude Managed Agents sessions is reported under a service account that Anthropic manages, with an ID of the form `svac_...`. It can appear in `/v1/organizations/usage_report/messages`, the usage endpoint of the legacy Usage and Cost API, and it isn't listed with the service accounts an organization creates itself.

Reporting code should accept such an ID even when the lookup against the company's own list finds no match. This applies to some sessions, not all. The legacy API supports Claude Console organizations, and new integrations should use the Usage and Cost Analytics API (beta).